**Updating allowed hosts when Azure DevOps moves to HTTPS**

Changing remotes is the users' part of moving Azure DevOps from SSH to HTTPS for Claude Desktop chats and tasks. The administrator's part is the list of allowed hosts: **Allowed network hosts** in Claude for Government, or `allowedEgressHosts` on Claude Desktop on third-party (3P). Where that list already permits the SSH host for Azure DevOps, the host from the repository's `https://` URL should be added as well, for instance `dev.azure.com` or `your-org.visualstudio.com`.